**Worked Example: Planning a Two-Program Setup on the Zoom Video SDK for Linux**

A developer plans two Linux programs. One is a headless bot that captures raw video, and the other is a desktop controller that sends the bot commands. The plan draws on the `video-sdk/linux` skill from the partner-built Zoom plugin for Claude, found in `anthropics/knowledge-work-plugins`.

*Reference code.* The skill names three sample repositories. For the bot, the relevant one is `zoom/videosdk-linux-raw-recording-sample`, the official raw data sample. For the controller, the developer looks at `tanchunsiong/videosdk-linux-qt-quickstart` if the interface will use Qt6, or `tanchunsiong/videosdk-linux-gtk-quickstart` if it will use GTK3.

*Session design.* The first draft has the controller in its own session, sending instructions to the bot through the command channel, the SDK's means of sending and receiving commands. That draft conflicts with the skill's guidance. The channel is scoped to a single session and does not carry across different ones, so sender and receiver have to be in the same session. The revised plan joins the controller to the bot's session.

*Threading.* The bot does its frame processing on a background thread and sometimes needs to call the SDK afterwards. The skill says that all SDK calls belong on the main thread and that background-thread calls return error 2 (Internal_Error). The developer therefore routes those calls through `g_idle_add()`, which schedules them on the GLib main thread.